Halfway through drafting a study plan for a wearable sensor, a biomedical engineer is pulled into a meeting and the session ends. He wonders whether he has to start over. The clinical-trial-protocol skill in Anthropic's anthropics/healthcare GitHub repository is designed to avoid that: if a run is interrupted, he restarts the skill and it resumes automatically from the last completed step. Progress lives in waypoints, files stored in the `waypoints/` directory. If `waypoints/intervention_metadata.json` exists, the welcome message includes this block:

```
✓ Found existing protocol in progress: [Intervention Name]
  Type: [Device/Drug]
  Completed: [List of completed steps]
  Next: [Next step to execute]
```

He sees the intervention name, whether it is a device or drug, the finished steps and the next one, and then selects a mode from the menu.